To keep typing in your terminal while the same Claude Code session is reachable from a phone or browser, launch an ordinary interactive session with the Remote Control feature turned on from the start. You can give it a name such as "My Project" by adding it as an argument, as in `claude --remote-control "My Project"`, or leave the name out. The flag is `--remote-control`, and its short form is `--rc`:

```bash
claude --rc
```